**How to show Claude Code's responses without markdown on macOS or Linux**

A MessageDisplay hook in Claude Code can rewrite assistant text as it appears on screen. These steps remove bold markers and inline code backticks.

1. Add a command hook for the event to your settings file:

```json
{
  "hooks": {
    "MessageDisplay": [
      {
        "hooks": [
          {
            "type": "command",
            "command": "${CLAUDE_PROJECT_DIR}/.claude/hooks/plain-display.sh",
            "args": []
          }
        ]
      }
    ]
  }
}
```

2. Save the script as `.claude/hooks/plain-display.sh` in your project:

```bash
#!/bin/bash
jq '{hookSpecificOutput: {hookEventName: "MessageDisplay", displayContent: (.delta | gsub("\\*\\*"; "") | gsub("`"; ""))}}'
```

3. Make it executable with `chmod +x`.

Claude Code sends each batch of new lines to the script on stdin, in the `delta` field. The script answers with `displayContent`, nested in `hookSpecificOutput` next to `hookEventName: "MessageDisplay"`, and that text is shown in place of the delta. A response that leaves out `displayContent` shows the original text. A batch with no markdown in it comes through unchanged.

The change is cosmetic. MessageDisplay hooks have no decision control, so the script can't block a message, alter what the transcript stores, or change what is sent to Claude. From the hook's JSON output, Claude Code acts on `displayContent` and throws away `systemMessage` and `continue`.

The script depends on `jq`. When `jq` is missing, or the script fails for another reason, Claude Code falls back to the original text. Nothing in the session reports the failure, and the only record of it is in debug output.